**You sent no message, yet the unpaused agent is busy**

Two explanations are worth checking when an agent on a self-hosted Claude Managed Agents server works unprompted after its pause is lifted. A new turn in an existing session can follow from a workflow run ending, such as when it hits its time limit. Brand-new sessions can come from the agent's scheduled deployments. Prevention happens ahead of the unpause. End each session's runs, confirm that they have left the list of open runs, and pause or archive any unwanted scheduled deployment.